**How to build a retry body in Python after Claude Sonnet 5.5 declines a request**

A retry that you write yourself gets no special treatment: the fallback model validates it as it would any request. Fields that one model accepts can be rejected by another. Forced tool use is one case, accepted by Claude Haiku 5.5 and rejected by Claude Sonnet 5.5.

The function below edits a request body, held as a plain Python dictionary, for a retry on Claude Sonnet 5, the only permitted fallback of Claude Sonnet 5.5.

```python
def build_retry(original, sending_token, has_fast_mode):
    retry = dict(original)
    retry["model"] = "claude-sonnet-5"  # use the ID for your platform
    if retry.get("thinking") == {"type": "between_tools"}:
        del retry["thinking"]
    if retry.get("speed") == "fast" and not has_fast_mode:
        del retry["speed"]
    if sending_token:
        retry.pop("fallbacks", None)
    return retry
```

1. Set `model` to the fallback model's ID on the platform that you call.
2. Handle `between_tools` thinking, which only Claude Sonnet 5.5 accepts. You can omit `thinking`, as the code does, or pick a type that the fallback model accepts. A credit token, which redeems fallback credit, survives only the omission, and only if the refused request sent `server-side-fallback-2026-07-01`.
3. Delete `speed: "fast"` unless you have fast mode on the fallback model.
4. Remove `fallbacks` whenever a credit token goes along.

Some checks remain outside the function. `output_config.effort` has to be one of the fallback model's effort levels, and async tools need support from that model. With a token, the destination must be a permitted fallback model, earlier `thinking` and `redacted_thinking` blocks go back unchanged, and every edit must be one that the credit's fields-that-must-match rules allow.